An operations technician tidying a config file swapped out the tools entry in a sandbox agent, and now sessions hang without finishing. He wants to know what he broke.

In the Docker self-hosted sandbox demo of `anthropics/claude-quickstarts`, the tools entry in `agents/sandbox-demo.md` is required and must name one specific toolset:

```yaml
tools:
  - type: agent_toolset_20260401
```

Each session's container runs `ant beta:worker run`, the worker process that serves the session's tools, and `agent_toolset_20260401` is the toolset this worker serves from inside the container. A server-default toolset includes tools the worker does not own, so the session stalls waiting on them. The fix is to restore the block exactly as shown and run `ant apply` again, which publishes a new version of the same agent.